Neither Microsoft Foundry (hosted on Azure) nor Amazon Bedrock lists Claude Opus 5.6 among the models whose token spending can be adjusted on a Messages API request. Their sibling platforms do: Microsoft Foundry (hosted on Anthropic) and Amazon Bedrock (bedrock-runtime) both include it. So do Claude Platform on AWS and the two Claude Models on Google Cloud offerings, Anthropic managed and Google managed. The setting in question is effort, passed in the Messages API as `output_config.effort`.